**To block a pending `drop_table` call, I'll just remove that tool from the agent. Does that reliably prevent it?**

Not everywhere. In a Claude Managed Agents session with async tools, removing a tool from the primary thread's agent makes the server close a waiting call to it. The server writes an error result (a `user.custom_tool_result` you didn't send, if it's a custom tool) and ignores any answer that comes later.

Two limits apply. The script that made the call, which the agent started, isn't ended and continues running. A self-hosted worker can also still run a call after it has been closed, so on such a worker the close is no way to prevent the drop.